**Deleting External Storage in the Claude API**

An organization removes an External Storage with the Delete External Storage endpoint, which belongs to the beta organization endpoints of the Claude API:

```
DELETE /v1/organizations/external_storage/{external_storage_id}
```

The single path parameter, `external_storage_id`, is a string that holds the External Storage ID. These IDs begin with the prefix `estrg_`, as in `estrg_01SDCCSbTxrXDpWc1phhtcfK`. One exception applies through Claude Platform on AWS: there, storage whose `provider_config.type` is `aws` is identified by its bucket ARN instead.

Whether the call erases anything depends on the state of the storage. Three kinds of storage are deleted at once: storage that is pending configuration, storage that is available, and storage that is active but has never been attached. Even these three are kept if an Enterprise Frontier Safeguards workspace policy lists them. Every other storage gets an HTTP 400 response, and the message in that response says what to do next.

A 400 from this endpoint does not always mean that nothing changed. When the storage is in the `draining` state, the 400 can mean that this very delete started a removal, and such a removal can't be undone. The way to find out is to get the storage and look at `status.removal_started`. A value of true means that the removal is under way, and the caller finishes it by deleting the same storage again later.